**Why answers have less room once reasoning is on**

An analyst at an insurance firm summarizes claim notes in bulk through the Claude API's Message Batches API, which runs many Messages requests together. He sized `max_tokens`, the maximum number of tokens to generate before stopping, to fit the summary alone. Now he plans to let Claude reason before answering and assumes that the reasoning is counted somewhere else.

It is not. In a batch request's `params`, tokens spent on thinking count toward that request's `max_tokens` limit, so reasoning and the visible answer share one allowance. This holds whether he sets `thinking` to `{"type": "adaptive"}` or to `{"type": "enabled"}` with a `budget_tokens` of 1,024 or more. He should set `max_tokens` high enough for both parts. The highest permitted `max_tokens` value varies by model, as do the accepted `thinking` types.